**Q: I'm new to trial statistics and don't have my own numbers for error rate, power or dropout. What does Anthropic's clinical-trial-protocol skill use if I leave them alone?**

When you supply no custom values, the skill from the life-sciences repository runs `scripts/sample_size_calculator.py` with three defaults. Alpha, the Type I error rate, is 0.05 (5%), passed as `--alpha`. Statistical power is 0.80 (80%), passed as `--power`. The expected dropout rate is 0.15 (15%), passed as `--dropout`. These defaults are the same for continuous and binary endpoints. Any value you do provide replaces the matching default in the command.